**Does the repository token go in the vault or on the resource?**

In the Java pattern for mounting a GitHub repository in a beta Claude Managed Agents session, the repository's token is set on the repository resource itself. What goes into the vault, the Managed Agents store for credentials, is the credential for GitHub MCP. Both pieces meet on `SessionCreateParams.builder()`, where `.addResource(...)` supplies the repository with its `authorizationToken` and `.addVaultId(...)` supplies the vault's ID.

```java
.addVaultId(vault.id())
.addResource(BetaManagedAgentsGitHubRepositoryResourceParams.builder()
    .url("https://github.com/org/infra")
    .mountPath("/workspace/infra")
    .authorizationToken("ghp_your_github_token")
    .build())
```